**I called the RBAC groups list for Claude Code managed settings expecting to see the config for each group, but there are no settings in the response. Did I miss a parameter?**

You didn't miss anything. `GET /v1/organizations/claude_code/managed_settings/rbac_groups`, in the beta Claude Code Managed Settings API for Claude Enterprise organizations, returns summaries by design. For every RBAC Group you get its ID (`rbac_group_id`), its status (`rbac_group_status`) and two timestamps (`created_at` and `updated_at`). The group's Claude Code managed settings themselves are never part of these entries.

No parameter changes that: the query parameters are `limit` and `page`, and both only control pagination. Use this list to learn which groups have settings, in what precedence order, and when they last changed.